`rubric.id` identifies an uploaded rubric after a Files API upload in the Anthropic Python SDK. A rubric is the markdown scoring document that a Claude Managed Agents outcome (beta) requires. The steps are to create the client, write the markdown to disk, and pass the path to `client.files.upload`:

```python
from pathlib import Path

from anthropic import Anthropic

client = Anthropic()

RUBRIC = """# DCF Model Rubric

## Output Quality
- All figures are in a single .xlsx file with clearly labeled sheets
"""
Path("/tmp/rubric.md").write_text(RUBRIC)

rubric = client.files.upload(file=Path("/tmp/rubric.md"))
print(f"Uploaded rubric: {rubric.id}")
```